**Q: How is analytics split up in the Papermark plugin's tool list? One tool or several?**

Several. The Papermark plugin in the Claude marketplace, which manages Papermark data rooms and tracked documents from Claude, includes four analytics tools: `get_dataroom_analytics`, `get_document_analytics`, `get_link_analytics` and `get_view_analytics`. Their names point to analytics for a data room, a document, a share link and a view, respectively. The plugin also has a `get_visitor` tool. Papermark's listing says that you can review page-level analytics from Claude to see what buyers and investors are reading.